Gathering customer evidence for a PRD or for roadmap prioritization, measuring how feedback looks after a product launch, and following sentiment trends are tasks that a Claude marketplace listing says its integration supports. The same list includes finding the top complaints and feature requests and uncovering why customers churn and what drives NPS. The listing belongs to Enterpret, which connects unified customer feedback to Claude.